**Compliance API 404 on organization, role, and group endpoints**

The organization, role, and group endpoints of the Claude Compliance API answer with HTTP 404 and type `not_found_error` when the ID in the path (`org_uuid`, `role_id`, or `group_id`) does not exist or has left the tree that the calling key can read. Roles and groups can be deleted, and an organization can be unlinked from its parent tree. The organization message names the `org_uuid` and says the "organization does not exist or the requester is not authorized to access it". Role and group messages are generic: `Role not found.` and `Group not found.`